**Questions and answers about `stop_details` in the beta Claude Messages API**

*What is `stop_details`?* It is an object on a `POST /v1/messages` response that gives structured information about why output stopped. It is `null` when the `stop_reason` has no additional detail to report.

*Which types exist?* Apart from `refusal` and `pause_turn`, there are eight:

| `type` | Meaning |
|---|---|
| `max_tokens` | The response reached `max_tokens`. |
| `server_timeout` | The response hit the server timeout. |
| `end_turn` | The model came to a natural stopping point. |
| `tool_use` | One or more tools were called. |
| `stop_sequence` | The model wrote a stop sequence. |
| `compaction` | The conversation was compacted by the server. |
| `model_context_window_exceeded` | The turn filled the context window. |
| `schema_enforcement_failed` | The output didn't match your schema. |

*Which of them say whether a token can continue the turn?* The `pause_turn`, `max_tokens` and `server_timeout` types include `resumption`. If its `type` is `available`, a `token` accompanies it. If its `type` is `unavailable`, that stop has no token.

*My answer was cut off. Which limit did it reach?* Check `stop_reason`. The value `max_tokens` covers both the limit you set in the request and the model's maximum. The value `model_context_window_exceeded` points to a different ceiling, the model's context window limit.

*Can I use output that failed schema enforcement?* No. A `stop_reason` of `schema_enforcement_failed` means the output didn't match the schema of your output format or strict tool. Throw the response away, and leave any tool calls in it unexecuted.